**Bedrock model access before using the Claude apps gateway**

*I'm about to add a Bedrock upstream to our Claude apps gateway. Do I have to go enable access to each Anthropic model in AWS first? That's what I was told.*

In commercial regions you don't, because Amazon Bedrock enables model access by default there. One account-level gate remains: Anthropic's one-time use case form. If someone in your AWS account has already submitted it, this step is done. If nobody has, open the Amazon Bedrock console, select an Anthropic model from the Model catalog, and complete the form. IAM permissions are a separate step, so the gateway's AWS principal still needs `bedrock:InvokeModel` and `bedrock:InvokeModelWithResponseStream` on the inference-profile and foundation-model ARNs.